Before asking Claude to point your widget at a different service, or to change the actions it uses, note down anything you entered in it, because that request clears the entries. The same loss follows if an app the widget relies on gets disconnected or turned off. Both rules apply to the home screen widgets that Claude builds from a chat in the Android app, which Pro, Max, and Ultra users can try as a beta.